**The Update operation on a Managed Agents session**

Update changes selected fields of an existing Claude Managed Agents session. It can override `title`, `metadata`, and the session-local `agent.tools` and `agent.mcp_servers`. The `budget` field, which is the session's spend cap, is more limited: it can only be changed or removed. `vault_ids`, the session's references to MCP credentials, is create-only, and an update request that sets it is rejected.